Lumin's tools, according to the extension's Claude marketplace listing, are designed for integration with any system powered by the Model Context Protocol. The listing states their aim as reducing friction and simplifying the way three things move through such a system: files, signatures and collaboration. These design goals are the listing's own account of the extension.